# Self-test: would Anthropic accept this federation setup?

These questions cover Workload Identity Federation (WIF), where a workload trades an identity provider's JWT for an Anthropic access token. JWKS stands for JSON Web Key Set, the issuer's signing keys.

1. An issuer uses `explicit_url` mode with `jwks.url` set to `https://keys.example.com:8443/jwks`.
2. An issuer uses `inline` mode with `issuer_url` set to `https://auth.corp.internal:9443`.
3. A 2 KiB assertion is signed with `HS512`.
4. A 20 KiB assertion is signed with PS256.
5. A rule's `condition` reads a variable called `token`.

## Answers

**1. Rejected.** URLs that Anthropic connects to must use `https`, port `443` (explicit or default), and a public DNS hostname resolving to public IP addresses, never an IP literal. The failure is `400 invalid_request_error` with the field name prefixed to the message.

**2. Allowed.** In `inline` and `explicit_url` modes, and in `discovery` mode with `jwks.discovery_base` set, Anthropic does not fetch `issuer_url`. It only string-compares the value with the JWT `iss` claim, so internal hostnames and non-standard ports are fine.

**3. Rejected.** Only asymmetric algorithms are accepted: ES256, ES384, ES512, RS256, RS384, RS512, PS256, PS384 and PS512. `HS256`, `HS384`, `HS512` and `none` are refused.

**4. Rejected.** The algorithm is acceptable, but an `assertion` may be at most 16 KiB.

**5. Wrong variable.** A `condition` is a Common Expression Language (CEL) expression that must evaluate to `true`, and its single variable is `claims`, the full decoded claim set with nested objects as nested maps:

```text
claims.sub.startsWith("repo:acme-corp/") && claims.ref in ["refs/heads/main", "refs/heads/release"]
```

CEL conditions are security boundaries. One that is `true` for more inputs than intended grants broader access than intended, so prefer the static matchers when they can express the constraint.